**`anthropic-version` and `anthropic-beta` headers for Create a Memory on Google Cloud**

`anthropic-version: 2026-10-21` and `anthropic-beta: agent-memory-2026-07-22` set the API version and the beta in Anthropic's Google Cloud (Anthropic managed) example for Create a Memory, the Claude API endpoint that adds a text document to a memory store. A third header declares the JSON body:

```bash
-H 'Content-Type: application/json' \
-H 'anthropic-version: 2026-10-21' \
-H 'anthropic-beta: agent-memory-2026-07-22'
```

The direct Claude API example and the Claude Platform on AWS example send identical version and beta values.